`text_editor_code_execution_create_result` and `text_editor_code_execution_str_replace_result` are two of the `content` forms of a `text_editor_code_execution_tool_result` block in the Claude Messages API. The create result has a single boolean, `is_file_update`. The string-replace result has an optional `lines` array of strings and four optional numbers: `new_lines`, `new_start`, `old_lines` and `old_start`.

```json
{"type": "text_editor_code_execution_create_result", "is_file_update": true}
```

```json
{
  "type": "text_editor_code_execution_str_replace_result",
  "lines": ["x = 2"],
  "new_lines": 1,
  "new_start": 3,
  "old_lines": 1,
  "old_start": 3
}
```